**Q: I've been using agent view in Claude Code for parallel tasks. What else is there if I want sessions to coordinate, or to run somewhere other than my machine?**

Agent view, a research preview, runs sessions locally, and you dispatch each one. The alternatives fit different needs:

- **Agent teams** coordinate multiple sessions that message each other.
- **Claude Code in the cloud** runs sessions in a managed cloud environment instead of locally.
- **Projects** has Claude coordinate parallel cloud sessions from one conversation and tell you which of them need you.

If you only want the sessions you already run to share what they discover, cross-session messaging lets them pass findings to each other.